**`tool_use.input` and the `truncated` check**

`input`, on a `tool_use` block from the Compliance API local session messages endpoint (Claude Enterprise), is JSON encoded as a string, not a nested object. Once the size cap cuts it, the string is no longer valid JSON, so the block's `truncated` flag should be read first. Fetching again with a larger `tool_use_input_max_bytes` recovers more of the string. This Python function handles one block from the parsed response:

```python
import json

def tool_input(block):
    if block["truncated"]:
        return None  # refetch with a higher tool_use_input_max_bytes
    return json.loads(block["input"])
```